**Q: I assumed that once SubQuestionQueryEngine splits my question, every piece treats my wording the same way. Is that safe with a word like "investments"?**

It isn't guaranteed. LlamaIndex's `SubQuestionQueryEngine` answers each sub-question separately, and the Claude Cookbook notebook "SubQuestionQueryEngine" (March 1, 2024; Python, configured with Claude Opus 5.5) shows the readings diverging. It asked "Compare the investments made by Uber and Lyft" over both companies' 2021 10-K filings and logged four sub-answers.

One Uber answer took the word qualitatively, listing incentives, market expansion, research and development, marketing, hiring and new products. The other three gave financial figures, including Uber's $2.3 billion in acquisitions, both companies' securities purchases, Lyft's term deposits, and Lyft's $267.0 million of net cash provided by investing activities. Check the logged sub-answers to see which meaning each one used.